**Can I pass `default` as the environment when starting a session?**

*We installed self-hosted Claude Managed Agents with the Helm charts, and someone told me the environment is called `default`. Is that the value I need?*

`default` is the environment's name, and a session needs its ID. The Helm charts create an environment named `default`, while the quickstart stack creates one named `compose-sandbox`. To get the ID that goes with a name, run this in the terminal pointed at your server:

```bash
ant beta:environments list
```

It prints each environment's name and ID. The ID looks like `env_01595EKxaaTTGwwY3kyXdtbs`, and it's the value for `environment_id`. If you run your own workers, use the environment ID that the admin CLI printed when you set them up.